Editing the live request code for every experiment has left a job posting writer's repository full of half-reverted Claude API settings. A measured latency search, which weighs many speed changes on an eval, keeps trial and rollout apart. While the search runs, the settings under test stay in the test runner or behind a flag. Once the user has chosen a result, its changes arrive as uncommitted edits, one change at a time, or as a patch file each where the user is away. They are committed only on the user's word. The report and the timing code come with an offer to commit them, and "don't commit" is one of the options. After cutover, the developer checks the production timing logs at the percentile that was chosen for the search.